**Which tool helpers keep bad streamed arguments away from `run`?**

*I maintain wrappers for the Claude tool runner (beta) in several languages and want one list for our team wiki.*

With `eager_input_streaming` enabled on a tool, the Claude API streams that tool's input without validating it, so protection depends on the SDK helper.

These validate and never call `run` on input that fails:
- TypeScript `betaZodTool`, which uses Zod
- Python `@beta_tool` on a function with typed parameters

These do not fully check the input:
- TypeScript `betaTool()` and PHP `BetaRunnableTool` hand `run` whatever was parsed.
- Java annotated classes, Go struct tags and Ruby `BaseTool` let a missing required field through.

For the second group, validate inside `run` or leave `eager_input_streaming` off for that tool. Note for the wiki that the two TypeScript helpers land in different groups.